**Q: I've been downloading files from Google Drive and pasting emails into Claude by hand. We just moved to the Team plan. Is uploading still the only way to give it context?**

Manual uploads aren't necessary for tools that have a connector, which is a link between Claude and a workplace app. The Claude Team plan includes connectors for Google Drive, Gmail, Google Calendar, GitHub, Microsoft 365 and Slack. Once connected, Claude can search and retrieve context from your existing documents, emails, calendars and team communications on its own. In your case, connecting Google Drive and Gmail replaces the downloading and pasting. Connectors are included with Standard seats as well as Premium ones.